**Two safety changes in Claude Code 2.1.229**

An IPv6 address in a sandbox network domain list took a bracketed form, such as `[::1]:443`, as of Claude Code 2.1.229; spellings that are ambiguous get fail-closed enforcement and show up in `/doctor`. The second change concerned git and gh commands with risky flags like `--force`, `--amend` or `--no-verify` (the list is not exhaustive). Such commands lost their automatic approval when issued through `/commit-push-pr`.